**When users question Claude's reasoning**

Only 3.2% of Claude.ai conversations in which users did not iterate included a challenge to Claude's reasoning, and only 5.7% had the user point out missing context. Where users kept refining their work over several exchanges, those rates were 17.9% and 22.8%, or 5.6x and 4x higher. Evaluating Claude's outputs was thus the area where the association between fluency and iteration and refinement stood out especially, according to Anthropic's February 2026 AI Fluency Index.